**Q: As I remember it, Claude's computer use does exactly one click or keystroke per turn. Still the case?**

That changed on August 19, 2026, when the computer use tool left beta on the Claude API as the `computer_toolset_20260801` toolset. It introduced batch actions, meaning that a single turn could contain several actions. Three other properties came with the release: requests needed no beta header, `zoom` was enabled by default, and each member of the toolset could be configured individually through `configs`. The toolset was available for Claude Fable 5, Claude Mythos 5, Claude Opus 5, Claude Sonnet 5, and Claude Opus 4.8. An existing integration needed changes to its request shape and tool handling to adopt it.